**Where does Claude's last reply get counted on the following cached request?**

It is counted as a cache write, along with the user's new message, because those two form the new conversation segment being cached. Tool definitions, instructions, RAG documents and the earlier conversation are counted as reads. This split holds for four-breakpoint prompt caching in the Claude Messages API when the request adds only a new user message and the fourth `cache_control` marker has moved onto it. Writes appear as `cache_creation_input_tokens` and reads as `cache_read_input_tokens`.